The `aud` claim in a Microsoft Entra token says which audience the token was issued for. Claude API Workload Identity Federation compares it with the federation rule's `audience`, and the two must be exactly equal. For v2.0 Entra tokens, `aud` holds the client ID of the app registration that represents the Claude API audience, written `<APP_ID>` below. Copy the value from a decoded token into the rule:

```json
{
  "match": {
    "audience": "<APP_ID>"
  }
}
```